**A files-only pilot with the inbox left out**

Yusuf administers Microsoft 365 for an engineering consultancy. The pilot group should use Claude for SharePoint documents only at first, so he removed Mail.Read and assumed the mailboxes were out of reach.

Claude's Microsoft 365 connector requests several overlapping mail permissions for work or school accounts. To block reading email, Yusuf revokes all of these in the Microsoft Entra Admin Center: Mail.Read, Mail.ReadBasic, Mail.Read.Shared, Mail.ReadWrite, MailboxFolder.Read and MailboxItem.Read. Mail.ReadWrite is on the list because it also allows reading. Revoking it has a side effect: Claude can no longer work with drafts or move or label messages. The tenant's grant may include further permissions, so Yusuf checks it too, and he notes that running admin consent again adds back every permission the connector requests.